**Two Claude models share a conversation, each with its own tool list. I've pinned both versions. Done?**

Not quite. Keeping each model's last `system` and `tools` is correct, but the setup still fails wherever one model runs the prefix check on another model's `thinking` blocks. That check is the preserved-thinking test that the conversation before a block is unchanged, and it runs once the API has established that the current model reads the other model's blocks.

On the requests of the model doing that check, set `prefix_mismatch_behavior` to `"drop_block"`. That value needs `adaptive` thinking. If you aren't using `adaptive` thinking, move both models to one shared `system` and `tools`, and delete all earlier thinking once.